The holdings-sanity component of Claude for Financial Advisors, a Claude Cowork plugin for advisors, runs seven data-sanity checks over the holdings and performance data of one household. The checks include temporal, magnitude, aggregation, reconciliation and completeness checks. They take place before any drift figure or tax figure is computed from that household's data.